**Two workloads, one that benefits**

Kwame manages the Claude API budget at a regional bank and wants quicker, cheaper requests. One team sends a different customer comment in every call with nothing in common between them. Another team sends the same long product handbook again and again with new questions.

Prompt caching, which saves Claude's preprocessing of an input and reuses it on later requests, suits the second team. Requests that use cached content execute more quickly, and the bank pays less for the cached portions of those requests.

The first team gains nothing, because prompt caching is only beneficial when the same content is sent repeatedly. For the handbook team, the initial request writes to the cache and follow-up requests read from it, provided the cached content is still alive. Its default lifetime is 5 minutes, refreshed by each reuse.